An installed `anthropic` release below 2.19.0 predates permission policies on custom tools, a feature that the Python SDK gained in that version. For this reason 2.19.0 is the lowest SDK version supported by the reference custom tool loop, the production pattern for answering custom tool calls in a Claude Managed Agents session. Check the interpreter as well when preparing a deployment, because the same loop calls for Python 3.11 or any later release.